Reading Outlook email from Claude relies on several separate Microsoft Graph permissions. To see metadata such as who sent a message, its subject, and its date, the Microsoft 365 connector asks for `Mail.ReadBasic`. To read the messages themselves, it asks for `Mail.Read`. For emails in mailboxes that the signed-in user has access to, including shared ones, the permission is `Mail.Read.Shared`. These three are part of a longer list of email permissions requested for work and school accounts.